**Where does the client ID for Sign in with Claude come from?**

*I'm about to build the authorization URL and it wants a `client_id`. Do I pick a string myself?*

No, you get it by registering. Before writing any code for Sign in with Claude, which is in beta, set up a sign-in app. Once that OAuth app is registered, copy its client ID from platform.claude.com. The value looks like `clid_01ABcDeFgHiJkLmNoPqRsTuV`. In a Python back end you can keep it as a constant beside the authorization host and your redirect URI:

```python
AUTH = "https://auth.claude.com"
# Copy from platform.claude.com after you register your OAuth app.
CLIENT_ID = "clid_01ABcDeFgHiJkLmNoPqRsTuV"
REDIRECT_URI = "https://app.example.com/claude/callback"
```

Replace the sample ID and redirect URI with your app's own values.